**Seeing a notice instead of passing cross-session messages to Claude**

Suppose you run several Claude Code sessions and want to know when one of them messages another, without the receiving session's Claude getting the message. You need incoming messages held: displayed as a notice, neither delivered nor discarded. One line in a Claude Code settings.json file asks for that behavior, using the `crossSessionInbound` key:

```json
{ "crossSessionInbound": "hold" }
```